To remove a stored Discord bot token from Claude Code's Discord plugin, the `DISCORD_BOT_TOKEN=` line has to come out of `~/.claude/channels/discord/.env`; when the file holds nothing except that line, the file itself is deleted. A user gets this result by passing the `clear` argument to the plugin's `configure` skill:

```
/discord:configure clear
```